**What Claude Code saves before repairing plugin install records**

Claude Code sometimes has to rebuild `installed_plugins.json`, its record of installed plugins, because the file is unreadable. It may also discard install records that none of its versions can use. Before either step it keeps a dated copy in the plugins root (by default `~/.claude/plugins`). These copies don't stay indefinitely, because the `cleanupPeriodDays` schedule ages them out. Look for these name patterns:

```
installed_plugins.set-aside.<date>.<hash>.json
installed_plugins.unreadable.<date>.<hash>.kept
```